**`thinking-binding-controls-2026-08-01` and advisor edits**

`thinking-binding-controls-2026-08-01` is the Claude API beta that provides `thinking.block_binding.prefix_mismatch_behavior`. It matters for the beta advisor tool, through which one model consults another: removing that tool, or changing its `model` or `caching`, edits `tools` and invalidates the thinking blocks already in the history. Where the history-editing check is enforced, as it is for every account on Claude Opus 5.6, Claude Sonnet 5.6, Claude Fable 5.2 and Claude Mythos 5.2, the edited request returns a 400 unless the setting is `"drop_block"` on that request and on every later one.